The Usage and Cost Analytics API lets an organization track its Claude fast mode usage and costs. Fast mode is the premium-priced option, enabled with `speed: "fast"`, that delivers up to 2.5x higher output tokens per second on supported models. While the `usage.speed` field in a Messages API response describes a single request, the Usage and Cost Analytics API covers fast mode activity across the whole organization.